**Q: A finding is gone from Claude Code Security. Can the audit trail show it was deleted, and how do I match the event to the finding number I remember?**

A permanent deletion appears in the Compliance API feed, `GET /v1/compliance/activities`, as `claude_code_security_vulnerability_deleted`. Two fields identify what was removed. `scan_id` is a string holding the tagged ID of the scan that the finding belonged to. `vulnerability_id` is the finding's numeric ID as shown in the product, so it's the value to compare with the number you remember.

Note the types when parsing: `vulnerability_id` is a number, not a tagged string like `scan_id`. Dismissing a finding is a different operation and is logged under `claude_code_security_vulnerability_updated`, so search that type as well if no deletion event turns up.